Sometimes a deal task centers on just one company: a named target, a buyer, a reference or a sample that needs to be understood. When the job at hand is resolving, validating or analyzing that single company within Grasp, the Grasp plugin in the Claude marketplace has a skill for it, called company-lookup.